Show notes for a podcast network come from a 1,500-token style guide plus each episode's outline. On Claude Sonnet 4.6 the guide was reused across requests, but on Claude Haiku 4.5 it is billed fresh every time.

Claude prompt caching skips, without an error, any prompt under the model's minimum length:

- **1,024 tokens:** Claude Opus 4.8, Claude Opus 4.1, Claude Sonnet 5, Claude Sonnet 4.6
- **2,048 tokens:** Claude Mythos Preview, Claude Opus 4.7
- **4,096 tokens:** Claude Opus 4.6, Claude Opus 4.5, Claude Haiku 4.5

The guide clears only the first tier, so among these models the network should choose from it. On Anthropic-operated platforms such as the Claude API, Claude Opus 4.1 is retired and Claude Opus 4.5 is deprecated. Claude Models on Google Cloud (Google managed) and Amazon Bedrock set their own retirement schedules. Bedrock's minimums are in its own prompt caching documentation.